Approval logic that treats every new message on the user's side as consent breaks when a slow tool finishes in the background. After Claude has ended its turn, an application on the Claude Messages API sends the finished call's output by itself, and Claude may react by calling tools or by ending the turn once more. The user agreed to nothing in that exchange. The message in question is the late-result `user` message of async tools, the feature that answers a slow call with `status: "running"` first, and it doesn't authorize a risky call.